Whether a person has to authorize the app divides Zoom's OAuth flows into two pairs. User OAuth and Device Flow both need a user's authorization, which makes them three-legged. Chatbot and S2S (Server-to-Server) OAuth let the app act on its own with no user taking part, which makes them two-legged. The OAuth flows guide of the partner-built Zoom plugin for Claude, in the anthropics/knowledge-work-plugins repository, lays out this grouping in a table.